On Google Cloud (Anthropic managed), the beta Update External Key endpoint for an organization's CMEK config is reached through `claude.googleapis.com`. The URL contains the Google Cloud project and the `global` location, and the bearer token comes from gcloud application-default credentials.

```bash
curl https://claude.googleapis.com/v1/projects/$ANTHROPIC_GOOGLE_CLOUD_PROJECT/locations/global/claudeOrganization/invoke/v1/organizations/external_keys/$EXTERNAL_KEY_ID \
    -H 'Content-Type: application/json' \
    -H 'anthropic-version: 2026-10-21' \
    -H "Authorization: Bearer $(gcloud auth application-default print-access-token)" \
    -d '{}'
```

The JSON body carries the fields to change, and omitted fields are left unchanged.